A video tooling developer has Claude run a batch export. It fails, prints nothing she can read, and some exported clips are missing. The result in Claude Code includes a line starting `Disk full:` that says the volume holding `/tmp/claude-501` has 3 MB free.

Lines starting `Disk full:`, `Disk quota used up:`, or `Nearly out of inodes:` follow a command that did run and exited with a nonzero code. Each names Claude Code's temporary directory, where Bash and PowerShell output is saved. Her `Disk full:` message says that whatever the command printed was lost and that its own writes may have failed with "No space left on device".

This differs from `The command was not started`, where nothing ran. She frees space on that volume, or restarts with `CLAUDE_CODE_TMPDIR` set to a directory on another one, and reruns the export. This wording applies from v2.1.309.